A sales rep is tired of opening a chat window every time an email ought to update a customer record. He wants it to happen on its own. Requests like his are where Tasklet came from. The team behind Tasklet had been building Shortwave, an AI-powered email client, since 2022, and Shortwave users kept asking, "Can the AI just run automatically?" They wanted the inbox to trigger a HubSpot update, a Notion edit or a Slack message without a chat window. While building that, the team realized the idea was bigger than email. An agent that could fire on inbox events could also fire on webhooks, schedules, RSS feeds and form submissions, and one running unattended in the cloud had no need to live inside an email client. Tasklet, built on Claude, became that separate product.